When you need to know what role a service account has in each of its workspaces, a single Claude API listing gives both the memberships and the roles. A value such as `workspace_admin` appears beside each workspace and describes the account's role there. The field carrying that value is `workspace_role`, and it is included in each entry of the List Workspaces For Service Account response (`GET /v1/organizations/service_accounts/{service_account_id}/workspaces`).